Fixing eye contact so a speaker looks directly into the camera, blurring or replacing the background, and adding titles, animated text, b-roll (supplementary footage) or lower thirds (on-screen text in the lower part of the frame) are ways to polish an edited video from Claude. All of them are features of Descript, a video and podcast editor listed as a plugin in the Claude marketplace.